**What the Claude Tag Skills view shows**

The Skills view in Claude Tag analytics reports two things about the skills attached in an organization's Slack channels. It shows how often Claude runs each attached skill, and it shows which skills go unused. Anthropic announced the view as a beta in its changelog on October 26, 2026, under the title "Claude Tag analytics show which skills get used."